**Moving a Jira issue to a new status**

Changing a Jira Cloud issue's status means performing a transition, and which transitions are available depends on the status the issue is in now. One request can name the transition, set a resolution and add a comment in Atlassian Document Format (ADF), with `204` signaling success:

```
{"transition":{"id":"31"},"fields":{"resolution":{"name":"Done"}},"update":{"comment":[{"add":{"body":<ADF>}}]}}
```

Per the jira plugin in Anthropic's claude-tag-plugins repository, that body is sent by `POST`, while a `GET` lists the currently valid transitions and, with `expand=transitions.fields`, their required fields. Both methods target `/rest/api/3/issue/{keyOrId}/transitions`.